## How to keep auto mode's server-side review when a gateway forwards Claude Code to Amazon Bedrock

These steps are for an LLM gateway that accepts the Anthropic Messages format from Claude Code and uses Amazon Bedrock as its upstream provider. The goal is to preserve the server-side classifier review that Claude Code's auto mode uses.

1. **Pick a supported Bedrock API.** Send the requests to Bedrock's InvokeModel API or to its Mantle endpoint. The Converse API doesn't support the review, so a gateway built on Converse loses it.

2. **Expect more than Bedrock accepts.** A client speaking Anthropic Messages sends Claude Code's full capability set regardless of where the gateway forwards it. The `anthropic-beta` request header, which lists capability values, carries the full set too, unless the developer has set `CLAUDE_CODE_DISABLE_EXPERIMENTAL_BETAS`.

3. **Relocate the beta values on InvokeModel.** Take the values from the `anthropic-beta` header that Amazon Bedrock accepts, the review's own value among them, and place them in the `anthropic_beta` body field as an array. The header name has a hyphen and the body field has an underscore.

4. **Leave `safeguards` alone.** The `safeguards` field must remain in the request body that goes to InvokeModel.

The selection in step 3 follows from the client's format. When Claude Code speaks the Amazon Bedrock or Google Cloud's Agent Platform format, it already restricts itself to the capabilities those providers accept. The same subset of `anthropic-beta` values is sent when a developer signs in to a Claude apps gateway, Anthropic's self-hosted gateway.